# Worked example: wrapping a large API with two tools

Suppose an MCP (Model Context Protocol) server must wrap a service with 80 endpoints. That passes the 50+ mark at which the `build-mcp-server` skill (mcp-server-dev plugin, anthropics/claude-plugins-official) advises against registering each endpoint as a tool. Its alternative is the search + execute pattern.

The actions go into a catalog, and a read-only discovery tool searches it. In this code `server` is a TypeScript SDK `McpServer` and `z` comes from zod.

```typescript
const CATALOG = loadActionCatalog(); // { id, description, paramSchema }[]

server.registerTool(
  "search_actions",
  {
    description: "Find available actions matching an intent. Call this first to discover what's possible. Returns action IDs, descriptions, and parameter schemas.",
    inputSchema: { intent: z.string().describe("What you want to do, in plain English") },
    annotations: { readOnlyHint: true },
  },
  async ({ intent }) => {
    const matches = rankActions(CATALOG, intent).slice(0, 10);
    return { content: [{ type: "text", text: JSON.stringify(matches, null, 2) }] };
  },
);
```

The `slice(0, 10)` call caps the reply at ten matches. Keyword matching is an acceptable first `rankActions`, with embeddings as the upgrade if precision matters.

A second tool runs whichever action was chosen:

```typescript
server.registerTool(
  "execute_action",
  {
    description: "Execute an action by ID. Get the ID and params schema from search_actions first.",
    inputSchema: {
      action_id: z.string(),
      params: z.record(z.unknown()),
    },
  },
  async ({ action_id, params }) => {
    const action = CATALOG.find(a => a.id === action_id);
    if (!action) throw new Error(`Unknown action: ${action_id}`);
    validate(params, action.paramSchema);
    const result = await dispatch(action, params);
    return { content: [{ type: "text", text: JSON.stringify(result) }] };
  },
);
```

An ID missing from the catalog raises "Unknown action". Otherwise the parameters are checked against that action's `paramSchema` before dispatch, and the result comes back as text. All 80 endpoints are reachable through two registered tools.